A veterinary clinic's scheduling app pulls shell commands out of Claude's prose with a regular expression, and the pattern breaks whenever the wording shifts. The Claude API's bash tool (`bash_20250124`) delivers the command as structured data instead. When Claude uses it, the Messages API response carries `stop_reason: "tool_use"`, and `content` can contain a `text` block followed by a `tool_use` block, the block that names the tool and its input. From `claude-opus-5-6`, that second block looks like this:

```json
{
  "type": "tool_use",
  "id": "toolu_01A09q90qw90lq917835lq9",
  "name": "bash",
  "input": {
    "command": "ls *.py"
  }
}
```

The clinic's code checks the stop reason, finds the block whose `type` is `tool_use`, and reads `input.command`. Since a `text` block may come first, the code selects by type and not by position. The application then runs that command in its own bash session.